# `applies_to_all_workspaces` compared with `workspace_ids`

The Anthropic Terraform provider (`anthropics/anthropic`, public beta) has a data source, `anthropic_federation_rules`, whose read-only `items` list describes federation rules, the rules under which an issuer's token is exchanged for an access token. Two attributes on each item say where a rule is enabled, and they do not carry equal weight.

| | `applies_to_all_workspaces` | `workspace_ids` |
|---|---|---|
| Type | Boolean | List of String |
| Meaning | When true, the rule is enabled for every workspace in the organization. | It holds the tagged IDs of the workspaces the rule is enabled for. |
| Workspaces created after the rule | They are included when the value is true. | The list names specific workspaces by ID. |
| At exchange time | A true value causes `workspace_ids` to be ignored. | It is ignored when the Boolean is true. |

The list can mislead a reader in two ways. It may be non-empty on a rule whose `applies_to_all_workspaces` is true, in which case the IDs it shows do not limit the rule at exchange time. It may also be empty on an older rule that carries only the legacy `workspace_id` binding, so an empty list does not by itself show that the rule has no workspace.

Reading the Boolean first resolves the first case: if it is true, the rule covers the whole organization regardless of the list.

A third attribute matters whatever these two say. A rule with `archived_at` set is archived and rejects token exchange. Such rules appear in `items` only when the data source's `include_archived` argument is true.